**Decision guide: shaping the data and scores of a Claude app eval**

Four questions settle much of the layout of an eval for a Claude-powered application. An eval here means a set of input cases, a way to run the app on each, and a way to grade each output.

**Has the grading method been chosen?** Choose it before designing the case file. Most cases have an `expected` field next to the input, and that field takes whatever form the grader needs. A grader should not be bent to fit a field that was designed first, and the field is not necessarily a correct answer.

**Which method is it?**

| Grading method | What goes in `expected` |
|---|---|
| Programmatic check, such as exact match or a label from a fixed set | The literal target |
| Pairwise comparison, where a judge model picks the better of two outputs | The baseline response to compare against |
| Pointwise rubric, where a judge model scores one output | Possibly the rubric text written for that case, which the judge reads |

**Does the set mix positives and negatives?** If some cases should trigger a behavior and others should not, report precision, recall and specificity, the confusion-matrix metrics. Accuracy by itself does not show which kind of mistake the app makes.

**Is the criterion a tradeoff?** A wish like "shorter is better, but not at the cost of completeness" is better served by a continuous measure than by a pass/fail line. Anyone can lay a threshold over continuous values afterward. Binary grades have already discarded the shape of the tradeoff.